**Q: Which authorization server should my MCP server advertise once OAuth goes through a Claude Platform MCP tunnel: the public hostname or the tunnel one?**

Advertise the tunnel one. When backend OAuth calls are routed through an MCP tunnel on Claude Platform (research preview), the MCP server's `/.well-known/oauth-protected-resource` response should reference the tunnel hostname as its authorization server:

```json
{
  "resource": "https://mcp.<tunnel-domain>",
  "authorization_servers": ["https://auth.<tunnel-domain>"]
}
```

The `resource` value is the MCP server's tunnel address, and the entry in `authorization_servers` matches the `issuer` in the authorization server's own discovery metadata. Your public allowlisted hostname doesn't appear in this response. It appears in the authorization server's metadata, as the `authorization_endpoint` that the user's browser visits.